**AUTONOMAD: Booking a Whole Trip Through Claude**

AUTONOMAD is a travel plugin listed in the Claude marketplace. Its listing sums up the product in one line: "Flights, hotels and tours booked in one payment, and changed when plans change, all from Claude." The central idea is that a trip made of several parts is purchased as one bundle, and the planning happens in conversation.

The process that AUTONOMAD describes begins with the traveler telling Claude what trip they want. AUTONOMAD then finds real flights, hotels and tours. After the traveler has picked among them, Claude supplies one link, and that link books everything together with a single payment. The traveler does not have to book each piece separately. According to the listing, the booking is confirmed in seconds and saved to Apple Wallet.

A plugin of this kind gives Claude tools, which are named functions that Claude can use. Five of AUTONOMAD's tools are for searching:

- `search_flights`
- `search_hotels`
- `search_activities`
- `search_events`
- `search_dining`

The tool names extend to events and dining, while the listing's description of the single-payment booking names three things: flights, hotels and tours.

The statements about one link, one payment, confirmation speed and Apple Wallet are AUTONOMAD's own claims, made in its marketplace listing.